**Worked example: 100 stamp requests, strict off and on**

A Claude Academy demo recorded in September 2026 tested strict tool use, the Messages API feature enabled by `strict: true` on a tool definition. It ran on Claude Haiku 4.5 (`claude-haiku-4-5`), and results may differ on newer models.

**Setup.** At Meridian, a fictional engineering consultancy, an assistant used a `queue_stamp_request` tool to queue drawing sets for a licensed engineer's stamp. A validator, the Pydantic class that checked every tool call, required license numbers in the form PE- plus five digits. The same 100 plain-language requests ran twice.

**First run.** The schema was handwritten and strict was off. The validator rejected 79 of the 100 requests. The handwritten schema had drifted from the validator: it declared the license number as a plain string without a pattern, so "PE 46196" was valid under the schema and invalid under the validator.

**Second run.** The schema was generated from the validator and strict was on. No request was rejected.

**What each change contributes.** With strict on, the API compiles the schema into a grammar, meaning rules for which tokens may follow, and Claude can sample only tokens that the grammar allows. This grammar-constrained sampling enforces what the schema says, so the schema has to say what the validator says. Generating it from the validator, usually Pydantic in Python or Zod in TypeScript, supplied the allowed format, and strict made Claude keep to it.

**Missing information.** Twenty-eight requests never mentioned a license. Strict governs the shape of the input and cannot supply a fact that the request never gave. The generated schema allowed null for the license number, and Claude Haiku 4.5 returned null for all 28.